Newly assigned to a team's Claude chatbot, Devon is reading traffic between the application and its tool provider and can't tell which messages matter. He wants a short list of what to learn first.

The application uses the Model Context Protocol (MCP). Once an MCP client (the bridge inside the application server) and an MCP server (the provider of tools) are connected, they exchange message types defined in the MCP specification. Developers mainly work with two pairs:

- `ListToolsRequest` and `ListToolsResult`: the client asks what tools the server provides and receives the complete list.
- `CallToolRequest` and `CallToolResult`: the client tells the server to run a specific tool with given arguments and receives the execution results.

In both pairs the client sends the request and the MCP server sends the result. These are the main types, so Devon starts with them.